**Can guidance written for Claude Fable 5.1 be reused on another model?**

A team that has learned how Claude Fable 5.1 reacts to edited histories can carry those rules over unchanged to one Opus model. The prefix check, which tests whether the conversation ahead of a replayed thinking block was altered, holds there in the same way. What cannot be carried over is the list of which models read whose thinking blocks, since that list is specific to each model. The Opus model that stands beside Claude Fable 5.1 in this sense, rather than under it, is Claude Opus 5.5.